A bookkeeper has been building a skill that turns monthly ledgers into charts. She has clicked through the test results in her browser, typed comments, and told Claude she is finished. How do her comments reach Claude?

Under the skill-creator skill, in Anthropic's claude-plugins-official GitHub repository, Claude reads a file named `feedback.json` once the user says the review is done. The file holds a `reviews` array with one entry per run. Each entry has a `run_id` that identifies the run, the `feedback` text the user typed, and a `timestamp`. A top-level `status` field carries a value such as `"complete"`.

```json
{
  "reviews": [
    {"run_id": "eval-0-with_skill", "feedback": "the chart is missing axis labels", "timestamp": "..."}
  ],
  "status": "complete"
}
```

A `run_id` like `eval-0-with_skill` lets Claude match each comment to the test case that produced the output.